Scanning the compile errors from a ported codebase, a staff engineer sees the same mistake repeated across many files and is about to assign each one as a separate fix. The survey build prompt in Anthropic's Claude Code Migration Kit (`05-survey-build.md`) handles the case differently. It says: "A recurring error pattern is a rulebook indictment, not N hand-fixes." The rulebook is the set of rules the migration follows, and a repeating error is treated as evidence against one of those rules.

The prompt gives Claude two instructions. It is to queue the rulebook amendment for the human, and it is to propose regenerating the slice of code that the rule touched. She would therefore receive an amendment and a regeneration proposal to consider, in place of a long series of individual patches for the same pattern.